**External Researcher Access Program: replies to unapproved applications**

Anthropic's External Researcher Access Program, which offers free API credits for high-priority AI safety and alignment research, receives a substantial number of applications, sometimes thousands in a single week. For that reason Anthropic cannot send individual responses to submissions that it does not approve. Anthropic also reserves the right to reject a submission for any reason and does not provide explanations to each applicant. All entries are carefully reviewed.